An app that reads or prunes deal data in Zoom Revenue Accelerator uses the same OAuth scopes whether it calls the current endpoints or their deprecated versions. Removing an activity from a deal is covered by `zra:delete:deal_activity`. Reading a deal's activities uses `zra:read:list_deal_activities`, reading one deal uses `zra:read:deal`, and listing deals uses `zra:read:list_deals`. Every one of these also has an `:admin` form. This mapping appears under Deals in the granular-scopes reference of the Zoom plugin, part of Anthropic's knowledge-work-plugins repository.